**Q: Setup's done. What should I try first in legal-builder-hub?**

The cold-start-interview skill of the legal-builder-hub plugin, from Anthropic's anthropics/claude-for-legal repository, suggests a small first task. Browse the registry of community skills, pick one skill that matches a current project, install it, and see how the allowlist gate feels. The allowlist gate is the check that a community skill goes through before it runs. Browsing is done with `/legal-builder-hub:registry-browser` and installing with `/legal-builder-hub:skill-installer`. If you would rather not choose, the skill offers an alternative in Claude's wording: "Or tell me what's on your plate and I'll pick." You describe your current work and Claude selects a skill.